Someone at a marketing agency linked Claude to an outside tool that nobody approved. The helpdesk supervisor found out by accident, and after three chat threads he still cannot say who set it up or who should remove it.

Surf AI targets this problem. It reads Claude usage from the Claude Compliance API, the interface through which security platforms monitor Claude activity, and detects unsanctioned MCP connections, meaning unapproved links made with the MCP open standard. It ties each connection to an accountable owner and drives remediation, so the supervisor has a name to go with each finding.

The Compliance API is available to Claude Enterprise plans and Claude Platform customers. In Claude Enterprise, Owners do not see the toggle, so he asks the Primary Owner to enable it at Organization settings > API. An access key then connects the instance to Surf AI.